**I assumed `page=2` would give me the second batch of user profiles from the Claude API. Isn't `page` a page number?**

It isn't. On the List User Profiles endpoint, `GET /v1/user_profiles`, `page` is a cursor: a string that you copy from an earlier response. Make the first request without `page` at all. That response includes a `next_page` value, and you send that value as `page` to fetch the following batch:

```bash
curl "https://api.anthropic.com/v1/user_profiles?page=page_MjAyNS0wNS0xNFQwMDowMDowMFo=" \
    -H 'anthropic-version: 2026-10-21' \
    -H "Authorization: Bearer $ANTHROPIC_API_KEY"
```

Repeat with each new `next_page` you receive. When `next_page` comes back as `null`, there are no more results and you can stop.